If a Claude API bill should consist of token charges alone, the place where each tool runs matters. Calls that the application itself executes, such as shell commands for the `bash` tool, leave the pricing unchanged from an ordinary request. The cost follows the output tokens and the total input tokens, and the `tools` parameter counts as input. These are client-side tools. Tools that Anthropic runs on its own infrastructure, known as server-side tools, can bring usage-based charges in addition to the tokens.